**Having Claude revise its own designs**

A user who wants brand assets checked against requirements such as exact typography, colors and spacing can put that check into the request itself. The prompt states the standards, asks Claude to evaluate and grade its own work against them, and asks for further iterations wherever the designs fall short. Claude Academy demonstrates this technique in the sample prompt of its "Create brand assets" use case.